A prompt that once nudged an earlier Claude model toward thoroughness deserves another look if the model now gathers large amounts of context or opens multiple lines of research without being asked. This pattern is characteristic of Claude Opus 4.6, which does more upfront exploration than its predecessors, particularly when the `effort` setting is high. The exploration frequently pays off in better final results, but guidance that encourages thoroughness needs adjusting for this model.